A systems administrator at a health plan has spent months tuning his company's Claude workspace. His manager proposes a quick trial: switch on the healthcare mode Friday, look around, and switch it off Monday if people complain.

That trial isn't possible. Enabling HIPAA on a Claude Enterprise organization is a one-way decision. Once HIPAA is enabled and the Business Associate Agreement (BAA) is accepted, the change can't be reversed from organization settings.

His tuning is affected too. Enabling HIPAA resets certain settings across the organization, and some configurations return to their defaults during the transition to a HIPAA-ready state. The onboarding modal and the Implementation Guide, which is downloadable during the flow, detail what changes. The BAA and the Implementation Guide must both be reviewed before the Primary Owner accepts.